The board-minutes skill of Anthropic's corporate-legal plugin has Claude present the board or committee meetings it found on the calendar as a numbered list, each with name, date, time and location, and then ask: "Which one are these minutes for? Or is it a different meeting not on here?" If the calendar connector is not authorized or returns nothing, Claude asks directly what meeting it is, on what date, and of what type, meaning full board or which committee.